**Splitting a ready result from the user's text**

Two requests sometimes work better than one when a slow tool's output and a user's message are both ready: first the `tool_result` block alone, then, after Claude's response, the user's text. With async tools on the Claude API, the usual pattern after Claude ends its turn puts both in one message. The split is for Claude Haiku 5.5, a model that is likelier to disregard the late output when user text accompanies it.